An Android user who asks Claude to create or manage a reminder won't be able to do so from the conversation, even though Claude on Android does handle alarms, timers and calendar events through the device's apps. The reason is platform availability. Reminder support exists only in Claude for iOS.